# Code review: Claude Code gateway profiles for Bedrock and Foundry

The change under review adds two PowerShell profiles that point Claude Code at the company's LLM gateway, a proxy in front of the model provider. The gateway issues its own credentials.

```powershell
# Profile A: Amazon Bedrock
$env:ANTHROPIC_BEDROCK_BASE_URL = "https://llm-gateway.example.com/bedrock"
$env:CLAUDE_CODE_SKIP_BEDROCK_AUTH = "1"
$env:CLAUDE_CODE_USE_BEDROCK = "1"
$env:ANTHROPIC_AUTH_TOKEN = $gatewayToken
$env:AWS_BEARER_TOKEN_BEDROCK = $bedrockKey

# Profile B: Microsoft Foundry
$env:ANTHROPIC_FOUNDRY_BASE_URL = "https://llm-gateway.example.com/foundry"
$env:CLAUDE_CODE_USE_FOUNDRY = "1"
$env:ANTHROPIC_FOUNDRY_API_KEY = $gatewayKey
$env:ANTHROPIC_FOUNDRY_AUTH_TOKEN = $oldToken
```

**Profile A, first three lines: approved.** The base URL, the skip-auth flag and `CLAUDE_CODE_USE_BEDROCK` make up the Bedrock gateway block. Teammates on Bash or Zsh set the same three names with `export`.

**Profile A, last line: remove.** With `AWS_BEARER_TOKEN_BEDROCK` defined, the gateway sees `$bedrockKey`, an Amazon Bedrock API key, in the `Authorization` header where `$gatewayToken` belongs. Having `CLAUDE_CODE_SKIP_BEDROCK_AUTH` set makes no difference here. Because this gateway hands out its own credential, the variable should remain unset.

**Profile B: choose one credential.** `ANTHROPIC_FOUNDRY_AUTH_TOKEN` takes precedence when it and `ANTHROPIC_FOUNDRY_API_KEY` are both present, so `$oldToken` goes out as `Authorization: Bearer` and overrides `$gatewayKey`. Keep the token variable if the gateway expects a bearer token, and give it a current value. Otherwise delete that line.

**Question for the author.** Does the Foundry gateway inject its own `Authorization` header? If so, neither credential line belongs in Profile B. Drop both and add `$env:CLAUDE_CODE_SKIP_FOUNDRY_AUTH = "1"`. Requests then leave without an Azure credential, and an `Authorization` header that we provide, such as one in `ANTHROPIC_CUSTOM_HEADERS`, is preserved.